# Worked example: a session in Claude Code 2.1.0

A developer on macOS opens a git repository in the Warp terminal and starts Claude Code, Anthropic's agentic coding tool, at version 2.1.0. Each step draws on a change from a recent release.

First she runs `/terminal-setup`. Warp became a supported terminal for that command in 2.0.74, together with Kitty, Alacritty and Zed.

Her prompt needs to point at a file, so she types @ to get file suggestions. Version 2.0.72 made these suggestions about 3× faster in git repositories.

Halfway through the prompt she decides on a different model and presses option+p. Switching models while writing a prompt was added in 2.0.65, and a colleague on Linux or Windows would press alt+p.

To toggle thinking she uses Alt+T. The toggle was on Tab until 2.0.72, which moved it to avoid accidental triggers.

Next she enters plan mode. No permission prompt appears, because 2.1.0 removed it and users can enter plan mode without approval.

Her question is where a certain function is defined and which code refers to it. The LSP (Language Server Protocol) tool from 2.0.74 covers that kind of code intelligence, with features such as go-to-definition, find references and hover documentation.

When she stops a response early, the "Interrupted" message shows in grey. It was red before 2.1.0, which changed the color for a less alarming appearance.